**Startup metadata fetch in the TypeScript and Python MCP authorization examples**

The TypeScript and Python Model Context Protocol (MCP) authorization example servers (protocol version 2026-07-28) request the authorization server's metadata as they start. An unreachable authorization server therefore makes them exit. The TypeScript version adds two checks: it throws when the metadata response isn't successful, and it throws when the metadata's `issuer` differs from the configured `ISSUER` constant.

```typescript
const metadataResponse = await fetch(METADATA_URL);
if (!metadataResponse.ok) {
  throw new Error(`Metadata request failed: ${metadataResponse.status}`);
}
const oauthMetadata = (await metadataResponse.json()) as OAuthMetadata;
if (oauthMetadata.issuer !== ISSUER) {
  throw new Error(`Unexpected issuer: ${oauthMetadata.issuer}`);
}
```